Once a quarter, an HR survey product sorts a mountain of free-text employee comments into themes. A script loops through them, calling Claude Haiku 5.5 once per comment at full price, even though the report is not due for days.

The Batch API is the cheaper route for this work. Batch API requests on Claude Haiku 5.5 receive a 50% discount, and it covers both input and output tokens.

Short comments fall into the tier for prompts up to 100,000 tokens, where the base price is $0.10 per million tokens (MTok) for input and $0.50 / MTok for output. Halved, those become $0.05 and $0.25. For prompts over 100,000 tokens, the base prices to halve are $0.50 and $2.50. The developer submits the comments through the Message Batches API with the model ID `claude-haiku-5-5`.